**The Anthropic Go SDK release for API version 2026-10-21**

*Which Go SDK release do I need for Claude API version `2026-10-21`, and what's the import path? My code still imports the module with no version suffix.*

Version 2.0.0 of the Anthropic Go SDK is the first to use API version `2026-10-21`. Its module path ends in `/v2`: `github.com/anthropics/anthropic-sdk-go/v2`. Install it with `go get`, then update your imports to that path, including subpackages such as `option`.

```bash
go get github.com/anthropics/anthropic-sdk-go/v2
```

```go
import (
	"github.com/anthropics/anthropic-sdk-go/v2"
	"github.com/anthropics/anthropic-sdk-go/v2/option"
)
```

The root package is imported under the name `anthropic`, and the library requires Go 1.25+.